`report/claims_source.md` is the file that the Clinical Trial Forecast skill's claim-extraction step takes as its report input. It holds the forecast report up to its first Appendix heading, and the step reads the whole of it. The prompt, found in Anthropic's anthropics/life-sciences repository, states this on its last line:

```
REPORT: the whole of report/claims_source.md (the report up to its first Appendix heading).
```